**Q: I keep seeing a Figma connector in the Claude marketplace. What is it actually for?**

It is the Figma MCP server, which the Claude marketplace lists under the tagline "Generate diagrams and better code from Figma context." Its purpose is to bring information from your Figma work into an AI agent's reach, so that the code the agent writes fits two things at once: the codebase you already have and the intent behind the design. The listing's own description is that the server "helps you pull in Figma context and generate high-quality code that aligns with your codebase and design intent." Diagrams are the other half of the tagline, since the same connector can produce them as well as code.